**Retrying a command outside the Claude Code sandbox**

Claude Code can run Claude's commands inside a sandbox, and sometimes the sandbox blocks one. The Boolean setting `sandbox.allowUnsandboxedCommands` decides whether Claude may then try the command again without the sandbox. Its default is `true`, which lets Claude retry with the `dangerouslyDisableSandbox` parameter, for instance after a block.

A value of `false` removes that route. Claude Code ignores the `dangerouslyDisableSandbox` parameter when the value in effect comes from user settings, the `--settings` flag, or managed settings. By default it does the same when the value in effect comes from a project or local file. While the sandbox is running, every command Claude runs is then sandboxed unless it matches an entry in `sandbox.excludedCommands`, the list of commands that run outside the sandbox.

Editing a file is not the only way to stop the retries. Within a session, run `/sandbox`, open the **Overrides** tab, and select **Strict sandbox mode**.

The key is valid in all four settings files: user (`~/.claude/settings.json`), project (`.claude/settings.json`), local (`.claude/settings.local.json`), and managed (what an organization deploys). A `false` in user settings, `--settings`, or managed settings overrides a project's `true`. The override from user settings requires Claude Code v2.1.285 or later.

One kind of command sits apart from this key. Commands that a person types at the `!` shell-mode prompt run outside the sandbox in most sessions, and that holds whether `allowUnsandboxedCommands` is `true` or `false`.